**In a teammate's Claude Managed Agents code I see `maxIdleMs: 0` passed to the tool runner. I read that as "time out immediately." Is it a bug?**

It's intentional: `maxIdleMs: 0` means no idle timeout. The option belongs to the session tool runner, the beta TypeScript SDK helper that runs allowed custom tool calls. Creating and driving it looks like this, where `runTests` is a tool defined with `betaZodTool`:

```typescript
const runner = client.beta.sessions.events.toolRunner(session.id, { tools: [runTests], maxIdleMs: 0 });

async function runTools() {
  for await (const call of runner) if (call.isError) console.error(`${call.name} failed`);
}
```

Iterating yields each call, with `call.isError` flagging a failure and `call.name` identifying the tool. To stop the runner, call `runner.abort()`, typically once your own event loop has seen the turn end.